The crossword-generator agent worked in a weekend demo, and now its developer wants to leave the same terminal process running for paying subscribers. That process is `ant beta:worker poll`, a worker that executes tool calls for a self-hosted Claude Managed Agents server. Run this way, it is only for a local experiment: it holds the environment key, runs all sessions' tools in one process, and doesn't clone repositories.

Anything beyond that experiment calls for the second pattern, in which every session gets a container of its own running `ant beta:worker run`. The container's image must meet the custom sandbox image requirements: the packages, the shell settings, and the scripts `cma-with-repositories` and `cma-with-egress`. The container must not receive `ANTHROPIC_ENVIRONMENT_KEY`, which the server accepts for all of the environment's sessions. It gets the work item's secret, which is valid for that one session.